# The MCP Inspector CLI's exclusive flags: questions and answers

**Which MCP Inspector client handles scripting?**
Only the CLI, started with `mcp-inspector --cli`. The web and TUI clients do not define any of the flags below, which fall into five groups.

**How does a command say what to call?**
It uses the invocation group. Besides `--method`, the group holds the tool flags `--tool-name`, `--tool-arg`, `--tool-args-json` and `--tool-metadata`, the prompt flags `--prompt-name` and `--prompt-args`, the event flags `--event-name` and `--event-arg`, and also `--uri`, `--cursor`, `--log-level`, `--metadata` and `--rename`.

```bash
mcp-inspector --cli node build/index.js --method tools/list
```

**What adjusts the way a call runs?**
A second group does: `--connect-timeout`, `--format`, `--output`, `--output-format`, `-q` (long form `--quiet`), `--strict`, `--verify`, `--require-digests`, `--app-info` and `--advertise-apps`.

**Which shells does `--completion` accept?**
`--completion <shell>` belongs to that same group and takes `bash`, `zsh` or `fish`.

```bash
mcp-inspector --cli --completion zsh
```

**Can the Inspector put a server under load?**
Yes, through the CLI's `--load` flag. Related `--load-*` flags set the shape of a run and the terms on which it is judged, among them `--load-rate`, `--load-concurrency`, `--load-duration`, `--load-max-p99` and `--load-scenario`.

**Which auth flags are CLI-only?**
There are nine: `--use-stored-auth`, `--stored-auth-only`, `--list-stored-auth`, `--relogin`, `--no-revoke`, `--wait-for-auth`, `--print-handoff`, `--dpop` and `--oauth-debug`.

**How does the CLI connect from a Server Card?**
The last group covers that, with `--server-card <url>` and `--card-var <key>=<value>`.